The maker of a note-taking assistant shows a banner when a user nears a usage limit, but the wording is a guess, since she cannot tell whether that account can keep going on extra usage. Separately, one tester's enormous batch of pasted snippets seemed to vanish.

Version 0.3.295 of the TypeScript Claude Agent SDK explains both. It added `overageEnabled` to `SDKRateLimitInfo`; on usage-limit warnings, the field tells whether the account has extra usage turned on. Her banner can read it and choose its message accordingly.

In that same version, `pasted_content` on user messages was changed to be ignored when it held over 1,000 entries and blocks in all. The count is a combined total of entries and blocks, so her app should keep that sum at 1,000 or below in each message.